**Organization settings > Products > Claude Code** is the Enterprise Admin Console page whose JSON sets Claude Code's `hooks` and `statusLine` for everyone in the organization. **Organization settings > People > Permission policies** is the route for a single group: the administrator opens the group's policy and edits the JSON in its **Claude Code** section. In both places, **Save changes** saves the edit. The two settings require Claude Code 2.1.336 or later.